**Scheduled tasks**, **Chat and Cowork unified**, and **Cowork in the cloud** are the settings an admin should check when Claude Cowork scheduled tasks don't move from the computer to the cloud on a Team or Enterprise plan. **Scheduled tasks** needs to be enabled, together with either **Chat and Cowork unified** or **Cowork in the cloud**. A custom role needs the same access.